# Welcome note for a new support agent: Linked billing tickets

Many tickets in your queue will come from customers who pay for our app's Claude API usage through Linked billing, a beta part of Claude Platform OAuth. Their Claude organization is billed, and the controls sit on Anthropic's pages, outside our product.

**Where to send people.** The Linked platforms page in their Claude Console, https://platform.claude.com/keys/linked-platforms. A member with the Admin or Billing role can see there what our app has cost this month and can set its spend cap, the monthly US dollar limit on what we can bill them.

**"Your app stopped working."** If our logs show `linked_organization_spend_limit_reached`, do not guess at the cause. The error has three possible sources and doesn't identify one, and we can see neither the customer's cap nor how much of it is used. Ask them to check:

1. Their cap for our app
2. Their organization's **Monthly spend limit**
3. Their credit

**"It was the cap. What now?"** They click our app, then **Edit spend cap**, and raise the amount or choose **Remove cap**. Removing it leaves our app under their default cap if they have one. Ask them to allow about a minute for the change. If they change nothing, the refusals run until 00:00 UTC on the first day of the next month.

**"How do we disconnect you?"** On the same page they click our app, click **Unlink**, and confirm in the dialog box. Anthropic emails their Admin and Billing members afterward, and that message doesn't say who did the unlinking.